Changing `docs_mcp` to `docs-mcp` is the kind of rename that a route on a Claude Enterprise MCP tunnel needs when its name has an underscore, a character that falls outside what a wildcard certificate covers. Plan for a side effect: the connector URL follows the name, so after you apply the change, the connector has to be added with its new URL. Check route names for underscores whenever the proxy writes `tls handshake failed` on every request.